**Helm and Docker Compose: the two MCP tunnel deployment methods**

Helm and Docker Compose are the two ways to deploy an MCP tunnel in Claude Enterprise. Helm deploys the tunnel stack on Kubernetes, using the chart named `tunnel`. Docker Compose deploys it on a Linux host, and Anthropic publishes a reference Docker Compose file for it. Each setup path covers deploying the tunnel and testing a tool call.